**My callbacks fire twice after a user leaves a Zoom Video SDK web session and comes back. I suspect I need to remove listeners on leave. Correct?**

Correct, according to the Video SDK Web preflight runbook in the Zoom plugin for Claude, which lives in Anthropic's knowledge-work-plugins repository. Its cleanup step says to remove listeners to avoid duplicate callbacks on rejoin. Cleanup also means leaving or ending the session and releasing helper and client resources.

That step of the runbook covers upgrades too. Before deployment updates, it says to re-check SDK version compatibility. One of its quick probes then confirms that leave/rejoin works without leaked listener or stream state.